A developer tuning the system prompt of a Claude-powered recipe assistant notices that after eight rounds of edits the prompt has doubled in length, and much of it reads like general encouragement. No single addition looked wrong when it went in.

The `/claude-api hillclimb` workflow, which improves an app by repeatedly changing it and rerunning a fixed eval, handles this with a de-fluff pass on each proposed change before it is applied. The pass cuts three things: platitudes, restatements of default behavior, and advice with no operational content, such as "be careful" or "think step by step".

The pass belongs in every round, not in an occasional cleanup, because fluff accumulates one reasonable-sounding sentence at a time. For the recipe assistant, a proposed rule about converting units stays in the change, while a line asking for careful answers is removed before the files are edited.